"Your Claude admin has disabled sending direct messages to Claude." is the reply Claude Tag (Claude in Slack) gives when DMs are turned off for the whole organization. The setting covers group DMs too, so the message appears both when you DM Claude and when you mention it in a group DM. You can move the request to a channel, or ask an Owner of your Claude organization to turn DMs back on.